**What gets stored when I use Claude structured outputs?**

*Is anything kept from requests where I send a JSON schema? I assumed the whole response gets cached alongside it.*

Neither your prompts nor Claude's outputs are stored. Structured outputs, the Claude API feature that makes responses follow a JSON Schema, has qualified eligibility for zero data retention (ZDR). The one item that is cached is the JSON schema itself, and it stays for up to 24 hours after it was last used. Strict tool use, meaning tools with `strict: true`, falls under the same terms because it runs on the same grammar pipeline. Note the caveat attached to this eligibility: restrictions apply to Covered Models.